Two `v1` segments appear in the URL for reading a workspace's rate limits on Google Cloud (Anthropic managed), since that URL is built from two parts. The front part, `https://claude.googleapis.com/v1/projects/$ANTHROPIC_GOOGLE_CLOUD_PROJECT/locations/global/claudeOrganization/invoke`, identifies the Google Cloud project and sets the location to `global`. The back part is the ordinary Claude API path `/v1/organizations/workspaces/$WORKSPACE_ID/rate_limits`, placed directly after `invoke`. Joined together, they address the List Workspace Rate Limits endpoint.